**Pointing an MCP call at the right tool with the right inputs**

For a server to pick the correct tool, a Model Context Protocol (MCP) client has to repeat the identifier it received during discovery, character for character. If `tools/list` reported `weather_current`, that exact string, not a shortened form, goes into the `name` parameter of `tools/call`. The inputs follow the JSON Schema that the tool published as `inputSchema`. For this weather tool that means a required `location` like "San Francisco" and an optional `units` like "imperial". In MCP version 2026-07-28 those values are sent in the `arguments` parameter.